**Q: Our Zoom Video SDK web app joins fine in my own tests. Before real users arrive, including people who come in late, what else should I make sure it handles?**

Three key points from the session join pattern in the partner-built Zoom plugin (anthropics/knowledge-work-plugins repository) apply. First, Zoom Video SDK web apps are event-driven, so you must set up event listeners, such as one for `peer-video-state-change`, to handle participant video. Second, on a mid-session join, when a user enters after others are already there, the app must manually render the videos of those existing participants. The NPM example does so by looping over `client.getAllUser()` and calling `stream.attachVideo()` for each other user with `bVideoOn` set. Third, join errors should be handled gracefully; the example wraps `client.join()` in a `try`/`catch` and passes failures to a `handleJoinError` function.